A developer at a ride-sharing company tracks the credentials that Claude uses from Slack, one row per credential. After a colleague replaces a secret outside the API, the tracker shows a new row and leaves the old one orphaned.

The Activity Feed gives the IDs needed to join them. For a Claude Tag Bundle's credential, `ccr_agent_proxy_credential_created`, `ccr_agent_proxy_credential_updated` and `ccr_agent_proxy_credential_deleted` all hold the credential's `id` in `credential_id`.

`ccr_agent_proxy_credential_rotated`, recorded when a secret is replaced outside the Claude Tag API, holds two IDs. `credential_id` is the credential's `id` after the change, and `previous_credential_id` is its `id` before the change. On that event, the tracker looks up the row by `previous_credential_id` and updates it to the value in `credential_id`. The Claude Tag API is in beta and available to Claude Enterprise organizations only.